**Q: Upgrade request denied by my team lead. Still have to create a Managed Agents agent with dynamic workflows this week. Options?**

Build that request outside the SDK, using cURL or `ant`, and leave a note to upgrade. The same fallback applies when no SDK release has the dynamic workflow types yet. The block your Claude Managed Agents (beta) request carries is:

```json
{
  "multiagent": {
    "type": "multiagent_20261001",
    "workflows": {"type": "enabled"}
  }
}
```

Resist the shortcut of forcing it through the old SDK. Don't cast the block or the `workflow_run.*` events, and don't silence the type checker to make them pass. Once upgrading is allowed, switch to the SDK's own types: `BetaManagedAgentsMultiagent20261001Params` in Python and TypeScript, with Python needing 1.13.0 or later.